**Decision guide: what a Binder Gauntlet interface score lets you conclude**

The Binder Gauntlet skill screens designed binders by ipSAE, an interface-confidence score averaged over fast ESMFold2, full ESMFold2 with alignment and Protenix with alignment. Its back-tests on PD-L1 (`binder-gauntlet/backtests.md` in Anthropic's life-sciences repository) recommend treating the score only as a floor-and-ceiling check.

**If a design scores with the negatives, it has failed.** In the back-test, all thirteen negatives stayed under 0.25 on the three-program mean, led by Top7 at 0.24, and no seed of any program put one at 0.5. Those negatives were presumed non-binders and were never assayed.

**If it scores with the binder anchors, send it to a protein scientist.** The anchors, natural and engineered PD-1, scored 0.83 and 0.84. Matching them earns a look and nothing more.

**If it scores above every real binder, do not infer tighter binding.** The back-tests say to expect this from a panel of designed helical miniproteins. These programs are most confident about idealised de novo proteins folded from one sequence and least sure of natural domains and antibody loops. Folding the binder without an alignment tilts the result the same way, and designs chosen with these programs score well on them by construction.

**If you want to rank designs by strength, do not use this score.** It reports confidence, not affinity. Recognised binders fell between 0.64 and 0.84 without following binding strength: the engineered PD-1, reported to bind thousands of times tighter than natural PD-1, led it by only 0.84 to 0.83. Avelumab, the one marketed antibody recognised, scored 0.83, and BMS-936559, which did not go beyond early-phase trials, scored 0.64–0.68.

**If you want to compare with antibodies, never use it.** The screen missed three of the five antibody-derived binders tested and three of the four marketed ones.